# How to Run tfcompat Against a Second Checkout

These steps compare two builds of the provider in anthropics/terraform-provider-anthropic with `tfcompat`, the repository's breaking-change tool.

**1. Check the prerequisites.** You need Go, Terraform 1.15.0 or later, and a second checkout of the provider to serve as the older side.

**2. Create the second checkout and run the tool.** Both commands run from the repository root:

```sh
git worktree add ../old origin/main
go run -C tools/tfcompat ./cmd/tfcompat -seeds "$PWD/tools/tfcompat/seeds.json" "$PWD/../old" "$PWD"
```

Here `../old` is OLD, the baseline, and the current directory is NEW, the checkout under test. The `-seeds` flag points to `seeds.json`, which supplies provider settings that are valid only together, such as the AWS and Google Cloud ones. If your change adds a setting of that kind, add a seed for it.

**3. Adjust options if needed.** The command has two forms:

```
tfcompat [-json] [-terraform PATH] [-work DIR] [-seeds FILE] OLD NEW
tfcompat serve CHECKOUT
```

When you pass `-work`, choose a short path. The Unix sockets in that directory must stay under about 100 bytes.

**4. Read the exit code.**

- `0`: every settable path of OLD was tested, and NEW is no worse.
- `1`: there are findings. A path that the tool could not test also produces this code, as a finding of kind `uncovered`.
- `2`: the tool could not run.

An exit code of 1 therefore does not always mean NEW broke something; it can also mean that part of OLD's schema went untested.